A team lead at a commodities trading desk wants her analysts to put questions about shipping and cargo data to Claude, but she is wary of any tool that could change records in a system her desk relies on. She wants to know whether connecting it could alter anything.

The Kpler plugin, listed in the Claude marketplace, answers that concern directly. It is an MCP connector that gives Claude read-only access to Kpler's maritime and commodities intelligence. Its listing states: "All operations are read-only; the connector cannot modify any data in Kpler's systems." Claude can therefore retrieve Kpler information and answer questions with it, but it has no way to edit what Kpler holds. She can add the connector from the Kpler listing using its Add to Claude link.